**The SDK boundary rule for `httpx` objects**

The SDK boundary is the line that decides which `httpx` code needs attention when the `anthropic` Python SDK goes from 0.x to 1.x. An `httpx` object crosses it in one of two directions: the application hands it to the SDK, or the SDK returns it. Only those objects are touched by the switch to `httpx2`, the fork of `httpx` that 1.x is built on. Arguments that are plain values need no edit:

```python
from anthropic import Anthropic

client = Anthropic(timeout=30.0, max_retries=3)  # identical on 0.x and 1.x
```